The group mappings path migrates Claude Enterprise members to custom roles through their identity provider (IdP) groups, and it is meant only for organizations that already enabled group mappings for role assignment. Go to Organization settings > Organization and access. In the role mappings section, assign the IdP groups that custom roles should govern to the "Custom" role, then save the changes. Members of those IdP groups are migrated on the next sync.